**`require "opentelemetry/sdk"` alongside the Anthropic Ruby SDK**

`require "anthropic"` loads the Anthropic Ruby SDK, and `require "opentelemetry/sdk"` loads the OpenTelemetry SDK for Ruby. A program that traces its Claude API calls starts with both lines. It also needs a tracer provider, the OpenTelemetry object that supplies tracers and handles the spans they record. Timing matters here: the provider has to be registered before the first Claude API call that you want to appear in a trace.

```ruby
require "anthropic"
require "opentelemetry/sdk"
```